Priya is a backend developer at a logistics company whose systems run on Google Cloud. Her team wants to call Claude from that environment, and she has been piecing together notes from scattered blog posts without finding a clear starting point.

Claude Academy offers a course for her situation, named "Claude on Google Cloud". It covers using Claude through Vertex AI, the Google Cloud service by which the course reaches the model. Its first module, "Accessing Claude with the API", places a lesson called "Vertex AI Setup" directly after "Accessing the API" and before "Making a request". Priya can open Claude Academy, find "Claude on Google Cloud" under Courses, and take those lessons in order, so that setup comes before her first request.